**Q: Do I have to bring both storage and an encryption key for Enterprise Frontier Safeguards on Claude Models on Google Cloud (Anthropic managed), or can Anthropic supply them?**

Only the bucket is mandatory. Enterprise Frontier Safeguards (EFS, in beta) on Claude Models on Google Cloud (Anthropic managed) can't be used without a storage bucket that you own. Supplying an encryption key is your choice, and a workspace that has none from you is encrypted with an Anthropic-managed key. You add both resources in one place: open the Data retention page in the Claude Console (https://platform.claude.com/data-controls/retention) and pick **Organization** at the top of the page. To bring a key, your organization also needs customer-managed keys turned on.